**Showing agent output as it arrives**

Carlos builds a live console for Claude Managed Agents in C#. His interface displays each session event only once it is complete, so users stare at a blank pane, and he wants partial updates for sessions and for threads.

The Anthropic C# SDK added this in two steps. Version 12.34.0 (2026-06-30) added Managed Agents event delta streaming, where a delta is an incremental piece of an event. Version 12.37.0 (2026-07-22) added threads delta streaming. Carlos needs 12.37.0 or later for both.

Each release brought further Managed Agents support. Version 12.34.0 also added agent overrides, reverse pagination, vault credential injection scoping, and agent and deployment webhook events. Version 12.37.0 also added model effort and initial session events.